`mcp_tool_reference` and `mcp_toolset_reference` are the two ways that a `tool_addition` block in the Claude beta Messages API points at MCP (Model Context Protocol) tools when making them available mid-conversation. The first identifies a single tool by `server_name` and remote `name`, the same pair that an `mcp_tool_use` block carries. The second takes only `server_name` and covers every tool in that server's toolset.

```json
[
  {
    "type": "tool_addition",
    "tool": {"type": "mcp_tool_reference", "server_name": "docs", "name": "search"}
  },
  {
    "type": "tool_addition",
    "tool": {"type": "mcp_toolset_reference", "server_name": "tickets"}
  }
]
```